The comments beside the text in Claude Docs come right before the text when moving by keyboard. Pressing Escape leaves the text, and pressing Tab until focus arrives on them completes the move. With focus on one of these comments, Return or Space (Enter or Space on Windows) opens it. The Down arrow goes to the next comment, and the Up arrow goes to the previous one.